Writing a runbook for a drone surveying company's labeling tool, a developer needs to tell admins which claude.ai switch can put new projects out of the tool's reach.

The switch is **Require trusted devices**. It sits under **Remote sessions** on the **Capabilities** page (https://claude.ai/admin-settings/capabilities) under **Organization settings**. While it's on, a private project that someone creates on a trusted device can start out protected. Protection applies to projects in the new projects experience and limits use to devices registered as trusted.

The runbook shouldn't offer turning the setting off as a fix for existing projects, since a protected project stays protected afterward. Requests for its project tags (beta, header `ce-project-tags-2026-10-09`) made with an Admin API key return the same `404` error as for a deleted project.